A 400 error is what the Messages API returns when a reply to a certain kind of Claude Opus 5.6 response holds anything besides `tool_result` blocks. The response in question is one that calls server tools and client tools together. The valid reply consists of `tool_result` blocks and nothing more. Claude Opus 5.6 produces these combined calls more often than Claude Opus 5.5, which is why the tool loop, the code that answers the model's tool calls, needs a check during migration.